**What comes back after a successful role update?**

I need to parse the reply when my script changes a member's role through the Claude API. Empty body, or the user record?

**Answer:** You get the user record. The Update User endpoint (`POST /v1/organizations/users/{user_id}`) returns an `OrganizationUser` object. The example 200 response contains `id`, `added_at` (a timestamp), `email`, `name`, `role`, and `type`, whose value is `"user"`:

```json
{
  "id": "user_01WxYzAbCdEfGhJkMnPqRsTu",
  "added_at": "2024-10-30T23:58:27.427722Z",
  "email": "user@example.com",
  "name": "Jane Doe",
  "role": "admin",
  "type": "user"
}
```

Note that `type` and `role` are separate fields: here `type` is `"user"` while `role` is `"admin"`. In Console and API organizations, `admin` cannot be assigned through the API.